**Q: Apart from the flight, seat and hotel tools, what else is in the SlickTrip plugin's tool list?**

Eight more tools appear in SlickTrip, the travel plugin listed in the Claude marketplace. Five carry "watch" in their names: `check_my_watches`, `watch_list`, `watch_details`, `watch_change` and `watch_stop`. The plugin lets you ask what you are tracking at any time, change an alert's price bar or notification channel, and stop an alert. The other three tools are `explore_destinations`, `find_places` and `recent_deals`. Using the plugin requires connecting a free SlickTrip account with Google, Apple or email.